The `terraform apply` command shown in the Claude Console for a Google Cloud customer-owned storage bucket, part of Enterprise Frontier Safeguards (beta), is visible only up to a point. It stops appearing once **Test setup** passes, or once the bucket is activated through the Admin API. Save the command before then, and hold on to the entire Terraform folder too.